**I've been calling Claude with my API key for months. I figured any key from my org could read another key's details through `GET /v1/organizations/api_keys/{api_key_id}`. Is that right?**

No. That route is the Retrieve API Key endpoint, which belongs to Anthropic's Admin API, and it requires an Admin API key. Authenticate the request with an Admin API key to get information about the key identified by `api_key_id`.

Two different keys are involved in the call: the Admin API key that authorizes the request, and the key being looked up, whose ID goes in the path. If all you want is to view or create your own API keys, the API keys page in the Claude Console is the place for that.